`troubleshooting/error-codes.md` is the file in the Zoom Meeting SDK Web skill that lists the SDK's error codes. The skill's troubleshooting index describes it as "All SDK error codes (3000-10000 range)". A companion file, `troubleshooting/common-issues.md`, offers quick diagnostics and fixes. Both belong to the partner-built Zoom plugin in Anthropic's knowledge-work-plugins repository.